A cloud session in the Code tab of Claude Desktop does its work away from your computer, and it can create a Git branch that has no counterpart on your machine. If you then open that session in the Claude Code CLI, which runs in your terminal, the local repository lacks the branch. The message you see in this situation is "Branch doesn't exist yet", and it points to a branch that has to be fetched.